Every answer in a car-maintenance chat appears twice: once as the text that grew on screen, and again as a finished bubble underneath. The developer had been generating random keys for the growing text because the fragments from Claude Managed Agents seemed to have no identifier.

Those fragments are live-preview events, `event_start` and `event_delta`, and they carry neither an `id` nor a `processed_at` of their own. The one identifier they hold is the `id` of the event being previewed, and it is all the app needs. Three fields always share one value: `event_start.event.id`, the `event_id` of every `event_delta`, and the `id` of the buffered event.

Keying the bubble by that value removes the duplicate. When the buffered `agent.message` with the `id` `sevt_01abc...` arrives, the app finds the bubble under `sevt_01abc...` and swaps in the final content.